**Can a Claude Tag allow entry cover every port?**

Not through `null`: an entry that allows requests has to give its port numbers as a list. Only an entry that blocks requests matches all ports when `ports` is `null`. Opening an allow entry to all HTTP methods and all paths does work that way, by sending `null` in `methods` and `path_patterns`:

```json
{
  "match": {"hosts": ["example.com"], "ports": [443], "methods": null, "path_patterns": null},
  "action": {"type": "allow"}
}
```

The body above is for the beta Claude Tag API, which Claude Enterprise organizations alone can use.